**Whose refusal is this?**

A Claude API application with fallback configured logs a response whose `stop_reason` is `refusal`, and the team wants to know who declined. Start with the likeliest explanation: each model that received the request turned it down. What comes back is then the final model's refusal, which need not be from the model first requested. The field that tells which model that was is `model`.